A sports-league scheduler has a C# back office and a Java mobile API, and both call Claude. A teammate copies the name of the trace-size setting from one codebase to the other, and it doesn't match.

The Anthropic SDK option that caps the content in each OpenTelemetry span (one step of a trace) is `traces.max_content_bytes`, and several languages spell it their own way:

- C#: `Traces.MaxContentBytes`
- Java, TypeScript, and PHP: `traces.maxContentBytes`
- Go: `option.WithOpenTelemetryTracesMaxContentBytes()`

The back office needs `Traces.MaxContentBytes`, and the mobile API needs `traces.maxContentBytes`. The limit concerns Full content mode (`content` in the SDK), where spans include prompts and responses and hold up to 0.75 MB by default. Raise or remove it when the observability platform accepts larger payloads, and lower it when the platform or a proxy rejects large requests.